For two months, Mateo's working group has debated a change to the Model Context Protocol (MCP) in meetings and long comment threads. The write-up is polished, the hypothetical cases are thorough, and nobody has written any code.

The group is missing a requirement: a Specification Enhancement Proposal (SEP) needs a working prototype before it can be accepted. This comes from the MCP design principle "demonstration over deliberation," under which MCP values working implementations over theoretical debates, and evidence from real usage over hypothetical arguments. Contributors are encouraged to prototype rather than design by committee. Mateo's next step is to build a running version of the idea, see how it behaves in real use, and support the SEP with that evidence. More rounds of discussion cannot stand in for the prototype.